**One full example: streamed tool use with Claude in PHP**

*Request:* I've seen scattered snippets and can't fit them together. Could someone post an end-to-end version for the Anthropic PHP SDK: an inventory prompt with tools, streamed, and a token count at the end?

*Expert:* This works on SDK v0.5.0+, with `$client` as your client and `$tools` holding your tool definitions:

```php
use Anthropic\Lib\Streaming\MessageAccumulator;

$stream = $client->messages->createStream(
    model: 'claude-opus-5-6',
    maxTokens: 64000,
    tools: $tools,
    messages: [['role' => 'user', 'content' => 'Check the stock level of item A-100']],
);

$accumulator = MessageAccumulator::forMessages();
foreach ($stream as $event) {
    $accumulator->accumulate($event);
}
if (!$accumulator->isComplete()) {
    throw new RuntimeException('The stream ended early');
}

$message = $accumulator->message();
echo $message->usage->outputTokens, "\n";
```

`MessageAccumulator` assembles the events into one message with parsed tool input. Input that wasn't valid JSON is empty there, so validate before running a tool.